Adjusting a litigation profile only makes sense once one exists. For that reason, a user of Anthropic's claude-for-legal litigation-legal plugin is sent to `/litigation-legal:cold-start-interview` first if `~/.claude/plugins/config/claude-for-legal/litigation-legal/CLAUDE.md` is absent or still contains `[PLACEHOLDER]` values. The check happens in the opening step, where Claude is instructed to read that plugin config together with the shared `~/.claude/plugins/config/claude-for-legal/company-profile.md`, which sits one level up. This step belongs to the `/litigation-legal:customize` skill.